**Claude on Amazon Bedrock**

Claude on Amazon Bedrock is one of two Claude API options that Anthropic lists for AWS, the other being Claude Platform on AWS. In this option, the Claude models are fully managed by AWS. Anthropic says customers can use it to build with unified governance and international data locality, and it summarizes the offering as "Frontier models inside the AWS security boundary."